**Q: Softr + Claude: just page layouts, or logins and permissions too?**

Both. With the Softr connector, which links Claude to your workspace in the Softr app builder, Claude can generate an app on top of your data and then add and arrange its pages and the blocks on them. It also handles who gets in and what they see: it can configure sign-up and login, set user groups and page permissions, and manage the app's users. A request for a portal where a certain group sees certain pages therefore falls within what the Claude marketplace listing for Softr describes.